Password protection and analytics are among the features listed for a plugin in the Claude marketplace that turns HTML made in Claude into a link. Notion, Dropbox, Figma and Drive are named in the listing as services it can be used with. The plugin that the listing makes these claims for is Send.